**Previewing who gets which Claude Code configuration**

Before switching an Enterprise organization to per-group server-managed settings for Claude Code, an Owner can preview the assignment member by member. A thorough test covers someone from every group, someone who belongs to multiple groups, and someone whom no group configuration matches. The member search for this preview is under **Check effective settings**, at the bottom of **Organization settings > Claude Code > Managed settings** on claude.ai. Group configurations aren't offered yet to organizations that have HIPAA enabled.